# Questions from the on-call rotation: advisor tool errors in production

These answers concern the advisor tool in the Claude Messages API, a beta feature (header `advisor-tool-2026-03-01`) through which a faster executor model asks a stronger advisor model for guidance while it generates.

**Our dashboards show no failed requests. Can advisor calls still be failing?**

Yes. A failed advisor call does not fail the request. The executor is handed the error and carries on without further advice, so the evidence sits in the response content:

```json
{
  "type": "advisor_tool_result",
  "tool_use_id": "srvtoolu_abc123",
  "content": {
    "type": "advisor_tool_result_error",
    "error_code": "overloaded"
  }
}
```

**Which codes point to load or slowness?**

Three do. `too_many_requests` says the advisor sub-inference was rate-limited, `overloaded` says it ran into capacity limits, and `execution_time_exceeded` says it timed out.

**Which codes describe the transcript or the configuration?**

`prompt_too_long` appears when the transcript is larger than the advisor model's context window. `model_not_found` appears when the advisor model named in the tool definition is not available. `unavailable` is the catch-all for any other advisor failure.

**We got an HTTP 429. Was that the advisor?**

No, a 429 on the whole request is how a rate limit on the executor shows up. A rate limit on the advisor surfaces as `too_many_requests` inside the tool result, and the request goes through.

**Does the advisor have a rate limit of its own?**

It shares one. Advisor calls draw from the same per-model bucket as direct calls to that model. If `claude-opus-5-6` is your advisor and you also call `claude-opus-5-6` directly, both kinds of traffic count against that one bucket.